Lucía, a network administrator at a publishing house, reads that deliveries to her trace collector failed with `invalid address`. She is sure the hostname is spelled correctly, so the message puzzles her.

That text comes from `delivery_health.traces.last_error` on an Anthropic telemetry destination, which the public beta Anthropic Terraform provider exposes through the `anthropic_beta_telemetry_destinations` data source. The message is `invalid address` in two cases: a hostname that doesn't exist, and an address that isn't publicly routable. With the spelling confirmed, Lucía should check that the hostname exists and that her collector's address is publicly routable.

Other example values of `last_error` are `temporary DNS failure`, `TLS failure`, `timeout`, `connection failure`, `HTTP error (status 503)` and `redirect (status 301)`. Each one describes the most recent failed delivery to the destination.